# A handover conversation about Compliance API keys

Priya, an organization owner in a Claude Enterprise tenant, was briefing her colleague Tom on Compliance Access Keys, the scoped keys that call the Claude Compliance API.

**Tom:** Where do I start?

**Priya:** With coverage, because it's decided at creation. A single-organization key sees that one organization and nothing else. A parent-organization key can access every organization under the parent.

**Tom:** Do I make both kinds in the same place?

**Priya:** No. The API settings page in claude.ai produces single-organization keys. For the parent kind you go to admin.claude.com, under Centralized Management.

**Tom:** Say I only need our organization.

**Priya:** Then the primary owner or an organization owner signs in to claude.ai and opens **API** under **Organization settings**. The address is claude.ai/admin-settings/api-access. Under **Keys**, you click **Create key**, type a name, pick at least one scope, and click **Create**.

**Tom:** I looked earlier and there was no **API** page.

**Priya:** That has two possible explanations. Your role may not be allowed to create these keys, or the Compliance API may not be enabled for the organization. The same two apply if the page opens but the compliance scopes aren't offered. I created a key with compliance scopes here last week, so I'd check your role first.

**Tom:** Once a key exists, can I look up the secret later?

**Priya:** You see the whole thing one time, when the key is created. It starts with `sk-ant-api01-`. Copy it straight into the secrets manager.

**Tom:** Could it go in the SIEM forwarder's config file?

**Priya:** Not there, and not in source control. Handle it the way you'd handle a production database credential.